Reviewers of a Model Context Protocol (MCP) contribution have to decide how closely to examine it. When AI helped produce the work and the author does not say so, that judgment becomes hard to make, and the project regards the omission as disrespect for the reviewers' time. These two concerns, setting the right level of scrutiny and respecting the people who review, are the stated grounds for mandatory disclosure in the MCP AI Contribution Policy.